`client.beta.environments.work.poller(...)` in Python has counterparts in two other SDKs. All three are the mid-level work poller for Claude Managed Agents self-hosted environments, which hands work items to an orchestrator that starts containers. Go builds it with `environments.NewWorkPoller(ctx, client, environments.WorkPollerOptions{...})`. TypeScript provides a class from a helpers module:

```typescript
import { WorkPoller } from "@anthropic-ai/sdk/helpers/beta/environments";

const poller = new WorkPoller({ client, environmentId, environmentKey, autoStop: false });
```

Here `autoStop` is `false` because the launched container owns the stop call.